The Grafana Cloud plugin for Claude has three prerequisites, as stated in its Claude marketplace listing. First, the user needs a Grafana Cloud account. Second, an administrator must accept the Grafana Assistant terms and conditions. Third, the user must hold the Assistant Cloud MCP User role, which users with Editor or higher have by default.